**Q: Python SDK. Skill folder is ready. How do I hand the whole directory to the API, and what do I import?**

Use the `files_from_dir` helper, which lives in `anthropic.lib` in the Anthropic Python SDK. Import it alongside the `Anthropic` client class, then pass its result as the `files` argument when creating the custom skill:

```python
import os
from anthropic import Anthropic
from anthropic.lib import files_from_dir

client = Anthropic(api_key=os.getenv("ANTHROPIC_API_KEY"))

skill = client.skills.create(
    display_name="My Skill",
    files=files_from_dir("path/to/skill")
)
```

The path points to the skill's directory, which must contain a `SKILL.md` file. In Python SDK 2.x the Skills API is generally available, so `client.skills` works without a beta header. The returned object's `skill.id` identifies the new skill.